# Worked example: reading one generated-file record with curl

A developer wants to show the name and hash of a file that the assistant created via tool use, before deciding whether to download it. The developer already has the file's id, in this case `claude_gen_file_abc123`, and a key for the Claude Compliance API. The id goes into the shell variable `CLAUDE_GEN_FILE_ID` and the key into `ANTHROPIC_COMPLIANCE_API_KEY`.

```bash
curl https://api.anthropic.com/v1/compliance/apps/chats/generated-files/$CLAUDE_GEN_FILE_ID \
    -H 'anthropic-version: 2026-10-21' \
    -H "Authorization: Bearer $ANTHROPIC_COMPLIANCE_API_KEY"
```

Two headers are sent. The first is `anthropic-version`, the string header that this endpoint takes, here with the value `2026-10-21`. The second is `Authorization`, which carries the compliance API key after the word `Bearer`. The endpoint also has an `x-api-key` string header, but it is optional and does not appear in this request.

A 200 response has this shape, shown with placeholder values:

```json
{
  "id": "id",
  "claude_chat_id": "claude_chat_id",
  "created_at": "2019-12-27T18:11:19.117Z",
  "filename": "filename",
  "md5": "md5",
  "mime_type": "mime_type",
  "size_bytes": 0
}
```

The developer uses three of these fields. For the label on screen, `filename` is the right choice, because it is the generated file's display name. For referring to the file in code, `id` is the opaque generated-file id. For the hash, `md5` gives the stored file's MD5 in lowercase hexadecimal. If no stored hash is available, `md5` arrives as null, so the developer's display prints "no stored hash" in that case.